Namespacing of Claude Code plugin agents happens automatically, per the plugin-dev agent-development skill, and the resulting name takes one of two forms. For a single plugin, the agent is known as `agent-name`. When subdirectories are used, the form is `plugin:subdir:agent-name`, with colons joining the plugin, the subdirectory and the agent's name.